When a Claude API request to add a service account to a workspace fails with HTTP 403, check `error.details.error_code` in the response body. Beyond the general HTTP errors that every method can return, the Add Workspace To Service Account endpoint at `POST /v1/organizations/service_accounts/{service_account_id}/workspaces` has a specific code paired with that status: `sandbox_egress_restricted`.